A firmware team replaced the stock system prompt in its Claude Agent SDK tool with one describing its own build conventions. Since then, Claude Opus 5 seems to launch helper agents for minor edits.

The swap removed something. Claude Code adds its own delegation instruction on Claude Opus 5 only when the `claude_code` system prompt preset is used. With a custom system prompt, or with the system prompt omitted, that instruction is absent, and Claude Opus 5 delegates to subagents more readily than prior models.

To keep the custom prompt, the team writes delegation guidance into it, with lines such as these:

```text
Delegate to a subagent only for large tasks that are genuinely independent and parallelizable, such as a wide multi-file investigation. If one subagent can complete the task, use one rather than several, and keep spawn counts low.
```